**Our claude.ai Projects are tagged with cost codes. How do I pull spend for CC4410 only?**

Use the `tags` filter on the Claude API's beta `GET /v1/organizations/analytics/cost` (header `anthropic-beta: analytics-usage-cost-2026-08-24`). `tags[claude_project][cost_code][]=CC4410` matches the tags of the claude.ai Project the usage ran in. The other form, `tags[claude_apps][cost_code][]=CC4410`, matches whatever value `tags.claude_apps[cost_code]` shows when used in `group_by[]`.

Filter keys and values are part of the URL, so they can appear in request logs. The filter also returns a 400 for a parent organization's API key, or where the organization can't use these tags. The endpoint needs a `read:analytics` or Admin API key and rejects organizations with HIPAA readiness enabled.